**Discarding a background session whose commits were never pushed**

To throw away a background session along with unpushed work, a Claude Code user on v2.1.260 or later deletes the session twice. That release made the first refusal report which branch the worktree was on and how many commits were unpushed, and made the repeat delete discard both the worktree and those commits, so anything worth keeping should be pushed first. Older versions of agent view (research preview) refused every attempt until the commits were pushed or the worktree was removed manually, saying only `worktree has commits that are not pushed anywhere`.